Least Agency, as Anthropic's guide "Zero Trust for AI agents" applies it to access control, means that an AI agent receives only the access required for its specific function. The authorization layer is what enforces it. The guide argues that authentication alone does not cover this need, because even perfectly authenticated agents cause damage when they are granted excessive permissions.